Treat a thinking title as display text. Titles are the short status lines that the Claude Messages API streams while Claude thinks, a beta feature enabled with `display: "titles"` and the `thinking-display-titles-2026-12-01` header. Three things about them can change: how they are worded, how many there are, and what language they are in. For that reason, an application shouldn't parse them or build logic on their content.